**Agent Battle: Questions Participants Ask**

Agent Battle is Anthropic's workshop in which a Claude Managed Agent, running in Anthropic's cloud, steers a local Minecraft bot to collect diamonds.

*Is Microsoft or Mojang involved?*
No. According to the README, the workshop is not an official Minecraft event, and Anthropic has no affiliation with, endorsement from or sponsorship by Microsoft / Mojang, which owns the Minecraft game, characters and trademarks.

*How can I watch my bot play?*
Open `http://localhost:8088/view` during a run. It displays the bot's first-person camera along with a live diamond counter and the inventory. The fallback address is `localhost:3007`.

*Why does that page answer "Cannot GET /view"?*
Port 8088 is occupied by a stale bot from an earlier clone. Either `./setup.sh --restart` or the Claude Code command `/cwc-fix` clears it.

*Should I restart when I see "bot is not connected to the relay"?*
Not immediately. The message means that the bot dropped its connection to the event server, and it reconnects by itself within seconds. Use `./setup.sh --restart` if the problem continues.

*What is the general reset?*
Try `/cwc-fix` in Claude Code, or run:

```bash
./setup.sh --restart && rm -f .agent_cache.json
```

*I attached the wiki MCP. Why is my agent ignoring it?*
The README describes this outcome: the wiki MCP supplies a `lookup()` tool, and when it is attached without a nudge in the prompt the agent never calls it.

*Why is my agent crafting items it already holds?*
A prompt written from scratch that overlooks the start_kit inventory can cause this. The README presents both behaviors as lessons about agent composition.